**`ActionContext.uiState`**

`uiState` is an object that the UI state and components design adds to `ActionContext`, the context passed to action handlers in the claude-agent-sdk-demos email agent. It has two TypeScript methods. `get` fetches UI state (persistent structured data) by ID and resolves to `null` if that state doesn't exist. `set` sets or updates the entire state.

```typescript
uiState: {
  // Get state by ID (returns null if doesn't exist)
  get<T>(stateId: string): Promise<T | null>;

  // Set/update entire state
  set<T>(stateId: string, data: T): Promise<void>;
};
```